**Zero cache reads after a 25-token addition**

Zero tokens read and 101,000 tokens written: Anthropic recorded that outcome in October 2026 after adding only 25 tokens to a fully cached conversation on the Claude Messages API. The test used the 5-minute prompt cache, automatic caching and a breakpoint on the system prompt, across Claude Haiku 5.5, Claude Sonnet 5.5, Claude Opus 5.5 and Claude Fable 5.1. The loss came from where the text went. Whether prepended or appended, it was a mid-conversation edit to the system prompt.